The `engine.create` hook is where a Claude Code mod adds or withholds `$` nouns, and version 2.1.323 (November 12, 2026) narrowed how it can do so. A `*`, namespace or negated hook on `engine.create` was changed to observe only, so adding or withholding a `$` noun requires hooking `engine.create` by name. `claude plugin validate` was also changed to fail a mod whose `engine.create` hook isn't written in the one accepted form. Mods that are installed keep loading.